**Q: I assumed the Claude Academy course on building an MCP server came with a sample project. What do I need to download and get running before lesson one?**

Nothing. The course at academy.claude.com/courses/build-an-mcp-server has nothing to download and nothing to run. Its lessons follow a fictional company as it builds an MCP (Model Context Protocol) server, which is a server that connects Claude to an API. The company's aim is to let its staff book meeting rooms by asking Claude. You learn from that worked example, and you should arrive able to read Python and having called an HTTP API before.